Short on space in a profile of a listed retailer, a vice president of acquisitions suggests dropping the market pricing figures because his team builds its own valuation models. S&P Global's Corporate Development (Corp Dev) tear sheet keeps them. Valuation Context is required for public companies, and if the tools return valuation multiples it must appear. It is not cut for space; the Ownership Snapshot (Section 7) is cut first. The reference agrees that Corp Dev teams do their own DCFs (discounted cash flow valuations), and Valuation Context is not a formal valuation. Its job is to provide the market context that a team needs to frame a potential bid.